Reference-match scoring grades a response by how closely it matches the expected output. If those expected outputs were themselves produced by a model, the score rewards imitating that model rather than being right. The distortion peaks in a model migration, for example when an application moves from one Claude model to a successor. Gold answers derived from the incumbent (the model being replaced) make it look best by construction, and the successor is penalised for every stylistic difference.